**Finding the source range for webhooks, connectors and file downloads**

A server that receives Anthropic's webhooks should expect them from either of two ranges: `160.79.104.0/21` or `153.61.216.0/21`. The same pair applies to connectors, Git hosts, inference hooks, identity federation, encryption key services, OpenTelemetry trace deliveries, and Claude Tag's connected services. File downloads use a different pair, `160.79.104.0/21` or `153.61.208.0/21`. All three ranges belong to Anthropic's outbound IP addresses. Other kinds of traffic exist that this breakdown leaves out.